A technical writer at a small agency is assembling a plugin catalog for her team in Claude Code. Her catalog file sits at `.claude-plugin/marketplace.json`, and her formatter plugin sits in `plugins/formatter`. She assumes paths start from the folder holding the JSON file, so she wonders whether she has to climb up a level first.

She doesn't. In a Claude Code plugin marketplace, a relative path plugin source resolves from the marketplace root, which is the directory that contains `.claude-plugin/`. The location of the JSON file inside `.claude-plugin/` plays no part. Her entry can be written like this:

```json
{ "name": "formatter", "source": "./plugins/formatter" }
```

Claude Code reads that path as `<root>/plugins/formatter`, which matches where her plugin already lives.